**Q:** First week with the Claude API. I heard Anthropic ships a ready-made skill for presentations. What do I literally type in Go to turn it on?

**A:** Declare it as an `anthropic.SkillParams` entry. The type `anthropic.SkillParamsTypeAnthropic` marks an Anthropic-provided Agent Skill, `"pptx"` is the presentation skill's ID, and the version is wrapped in `anthropic.String`. Pass the slice through `Container`, and include a code execution tool, since skills need one.

```go
skills := []anthropic.SkillParams{
    {Type: anthropic.SkillParamsTypeAnthropic, SkillID: "pptx", Version: anthropic.String("latest")},
}

response, err := client.Messages.New(ctx, anthropic.MessageNewParams{
    Model:     "claude-opus-5-6",
    MaxTokens: 16000,
    Container: anthropic.MessageCreateParamsContainerUnion{
        OfContainers: &anthropic.ContainerParams{Skills: skills},
    },
    Tools: []anthropic.ToolUnionParam{
        {OfCodeExecutionTool20260521: &anthropic.CodeExecutionTool20260521Param{}},
    },
    Messages: []anthropic.MessageParam{
        anthropic.NewUserMessage(anthropic.NewTextBlock("Create a 3-slide presentation on solar power")),
    },
})
```

The Anthropic Go SDK handles this on the non-beta client.